For a seminar on technology in human services, a social work graduate student needs a real case of a small nonprofit that uses AI in its engineering while people still do the counseling.

Anthropic published a customer Q&A that fits, titled "RAINN brings crisis support to encrypted messaging platforms with Claude" and filed under its Beneficial Deployments category. The interviewee is William Bondurant, CTO of RAINN, the Rape, Abuse & Incest National Network, which is listed as a small organization in North America. Bondurant leads the engineering work that extends RAINN's reach to new channels, including the hotline interface on encrypted messaging platforms like Signal. The conversation covers how RAINN's engineering team uses Claude Code to build infrastructure for crisis support while keeping the crisis support itself fully human. The student should note when citing it that the conversation was edited for length and clarity.